# Worked example: allowing one plugin MCP server on a shared gateway in Claude Desktop on 3P

An administrator of Claude Desktop on 3P (third-party) runs several remote MCP servers behind one gateway. A plugin declares one of them, named `tickets`, in its `.mcp.json` at `https://gateway.example.com/tickets`. She wants sessions to connect to that server and not to its neighbors.

**First report.** A user sees "Disabled by your organization". For this message, and for "Your organization’s policy doesn’t allow `<server-name>` to run.", the check is whether `allowedPluginMcpServers` is an empty list. Here it is. That setting and `deniedPluginMcpServers` choose which plugin servers sessions connect to, and users can't sign in to a server that the lists keep out.

**Writing the entry.** Her draft names only the gateway host. An entry without a path covers the whole host, so it would cover every server on the gateway. She enters the whole address of `tickets` instead.

**Second report.** A user of another plugin sees "Your organization’s policy may not allow `<server-name>` to run." This wording calls for two checks: whether the lists allow the server, and whether its entry is valid. That server isn't on the allowlist, as she intended.

**Third report.** Someone sees "Claude can't access `tickets`." The check is whether that user has signed in, and he hasn't. When he tries in **Code**, the app says "Open a Code session that loads this connector, then try again". He starts a local Code session that loads the plugin and tries again.